**Our gateway's model list responds fine, but we can't get any Claude models into it. Is there a way to get Claude for Outlook going without logging everybody out?**

Usually there is. On an LLM gateway with `gateway_api_format: anthropic`, where `GET /v1/models` succeeds but can't include Claude models, serve Claude Opus 4.7 under the ID `claude-opus-4-7` if you can. For users who are already signed in, Outlook then usually sends messages to that ID. Their messages work with no log-out, although the model menu stays absent. People who sign in later don't get this automatically: they have to type `claude-opus-4-7` on the "Enter model name" screen, so share the ID with them.